A crime-drama writers' room tool has run happily on the Claude API, with refused scene requests passed automatically to a second model. The studio then deploys the same code on another platform, and every call fails with a 400 `invalid_request_error`:

```text
fallbacks: Extra inputs are not permitted
```

The automatic handoff is server-side fallback, a beta offered in two places: the Claude API and Claude Models on Google Cloud (Anthropic managed). On both, the beta header `server-side-fallback-2026-07-01` switches it on, and a request without an accepted beta gets this same message, so the header is worth checking. If the header is right and the platform simply doesn't take the `fallbacks` field, the studio should drop the field there and use client-side fallback, which handles the retry from the client instead.